**Moving to `computer_toolset_20260801` takes more than a rename**

`computer_toolset_20260801` is the computer use toolset, and it can take the place of `computer_20251124` or `computer_20250124` when a Claude model rejects one of those versions with a 400. It works only on models that support the toolset. After swapping the type, make the other changes that the migration from `computer_20251124` requires. The alternative is to send the earlier tool version listed for your model and platform, provided one exists.